**Can a 17-year-old use Anthropic's consumer services, and can Claude make photorealistic media?**

The answer to both questions is no. Someone who is 17 falls below the minimum age of 18 that Anthropic sets for its first-party consumer services. Photorealistic images and photorealistic video are also not among the outputs that Claude produces. These two limits belong to the Safety by Design approach that Anthropic takes to child safety.